**Can I send an access token to the Claude Admin API in `x-api-key`, the way I do with my keys?**

Use the `authorization: Bearer` header for an access token. The Admin API, Claude Platform's interface for managing an organization's members, workspaces, invites, and API keys, takes Console Admin API keys, personal keys, and service account keys in either `x-api-key` or `authorization: Bearer`, while access tokens travel in the bearer header.

The token also has to carry the right scope, which is `org:admin`. A scope is a permission attached to the token, and this one is what the Admin API requires. For a user to obtain such a token, that user must hold the admin role in the organization.